**Transparency log endpoints return 404. So the organization doesn't exist, right?**

You can't conclude that. The Access Transparency transparency log endpoints (beta, Claude Compliance API) use `404` in four situations:

- The request carried no key.
- The key is neither a Compliance Access Key nor a Console Admin API key.
- The key is valid, but there is no log it can read.
- The position you requested is not available.

The third case intentionally covers three causes that look identical: an organization beyond the key's scope, one that doesn't exist, and one whose log hasn't been created. A log comes into being when the first Access Transparency event is recorded after enablement. Disenrollment is not a cause, as those logs continue to be served.